Separate Claude API keys for development, testing and production are recommended wherever possible. Giving each environment its own key brings two benefits. Usage can be correlated with different internal use cases. And if one key is compromised, the organization can quickly disable just that use case, which limits the potential damage to the part of the work that relied on that key.